# Before closing anything in Claude Enterprise

The new deployment of Claude Desktop on a third-party provider (Claude Desktop on 3P) may still depend on domain and single sign-on (SSO) settings, so the Anthropic account team should confirm which ones before anything is shut down. Ending the Claude Enterprise plan is the next conversation with the same team. Deleting the organization itself takes a request to Anthropic Support, and the role that must send it is the Primary Owner.